Give `review_expiry_days` a value at least 8 days longer than the time allowed to respond to a case, a figure you get from Anthropic. In an Enterprise Frontier Safeguards (EFS) S3 bucket, every object whose name starts with `review-` expires, whether or not its review is complete. Lowering the number affects existing content and can expire older files and remove earlier versions. A file that expires, is replaced or is deleted persists as a noncurrent version for the same number of days again, or at most 3 for a summary. Deleting all versions removes it at once.